Pointing a Claude project at one specific SharePoint site, or limiting searches to an approved list of sites, isn't possible. The boundary of a search is the user's existing access: all SharePoint content that the user is permitted to access is in scope. The reason is that Claude's Microsoft 365 connector, which reaches SharePoint through a work or school account, does not support Sites.Selected.